Priya runs the platform team at a logistics company. Her engineers already send their scripts' model calls through an internal proxy, and now they want a desktop app for working with Claude. She would like that traffic to take the same road instead of opening a second one.

Claude Desktop on third-party (3P) can do this by using an LLM gateway that the company hosts as its inference provider. The gateway can be LiteLLM, Portkey, or an in-house proxy like Priya's, provided it implements the Anthropic Messages API. Once the app is configured, sessions in both the Claude tab and the Code tab send their model requests to the gateway. The gateway forwards each request to the provider that serves the Claude models, and the responses return to the app through the gateway.